**Is one generic failure exit code OK for an Agent Skill script, or should I bother with more?**

Use more than one. A script bundled in an Agent Skill should return distinct exit codes for different failure types, such as not found, invalid arguments and auth failure. A single code for every error doesn't tell the agent which kind of failure occurred.

The codes also need documenting. List them in the script's `--help` output so that the agent knows what each one means. `--help` is the primary way an agent learns a script's interface, which makes it the right place for that list. Keep the descriptions brief, since the help text enters the agent's context window.